**Technology is fine, but people make mistakes. Are Anthropic staff trained on privacy at all, or is it just the engineers?**

All employees are trained, not only engineers. Anthropic gives every employee security and privacy training annually. The training is one of the organizational security measures that protect the data of people using its consumer products, such as Claude Free, Pro and Max, and Claude Code when used from accounts on those plans. The same group of measures includes regular security assessments, comprehensive system inventory management, and secure company device management policies. Anthropic lists these as examples of the industry-standard measures it uses, so the list is not exhaustive.